**We edited a vault credential and archived two agents on Tuesday, and the backup is from Monday. What state will self-hosted Claude Managed Agents be in after the restore?**

Monday's state. A database restore puts agents, environments, vault credentials, and sessions back as they were in the backup, so both agents will be unarchived and the vault credential will hold its Monday value.

Once the old server runs and your client points at it, repeat each change that you made after the backup: archive the two agents again and redo the credential edit. If Tuesday's edit replaced or removed the credential, revoke the earlier one at the service that issued it before starting the server, because the server can use restored secrets as soon as it starts.